**When Claude Code warns about lost transcripts and expiring logins**

Three days before a login expires is when Claude Code shows its expiry warning, down from five days earlier on. Silent transcript loss was addressed at the same time. If a full disk or another cause makes transcript writes fail, or if an inherited environment variable has switched session saving off, the user is warned. Both changes shipped in Claude Code 2.1.217.